A physical therapist who practices alone assumes no insurer will spend real time negotiating with a one-person office. Curative has made signing such practices one of its core strategies: it goes after smaller providers that larger networks have often overlooked.

Lower cost per deal makes that possible. Anthropic's November 10, 2026 article reported that each contract completed by Gwen, Curative's provider-contracting agent built on Claude, took about 20 million tokens, roughly a tenth of the original cost. Each run of Gwen also deals with just one provider.

Curative CEO Fred Turner described the effect this way: "The agent will happily give you the same level of attention whether you are a large hospital system or if you're a solo provider. From that agent's perspective, this provider is its only focus."